A product manager suspects that work stalls long before it reaches review, somewhere between a request and finished code, and she wants numbers. Anthropic's "The path to an AI-native SDLC" (December 17, 2026) gives start points, end points and data sources for the early stages of the software development lifecycle:

| Stage | Measure the time from | Data source |
|---|---|---|
| Plan | Request created → requirements approved | Tracker |
| Design | Requirements approved → spec approved | Tracker or design docs |
| Build and test | Ready to build → PR ready for review | Tracker and PR history |

PR stands for pull request. These measurements belong to Step 2, "Find your bottleneck", which uses data from the last one to three months and looks for the stage with the longest wait.